**`inferenceBedrockServiceTier`**

`inferenceBedrockServiceTier` is an enum key in Claude Desktop on 3P (Claude Desktop using third-party inference), available since version 1.5186.0 and labeled **Bedrock service tier**. It accepts `flex` or `priority`, and its value is sent as the `X-Amzn-Bedrock-Service-Tier` header. Leave it unset for on-demand. The key is ignored when the provider is Bedrock Mantle, Amazon Bedrock's Anthropic-native API surface.